FLP (Fiori launchpad) Sandbox configurations are modernized separately in the UI5 Modernization plugin, a claude.com marketplace listing for SAPUI5 and OpenUI5 apps whose requirements are a UI5 project with `ui5.yaml` and a clean git working directory. While `/modernize-ui5-app` launches the five-phase workflow, the command to use for these sandbox configurations is `/modernize-flp-sandbox`.